**Welcome note for an engineer joining a Claude legal summarization team**

You will be building on Claude, Anthropic's large language model (LLM), to shorten the hours that lawyers spend reading. Contract review, litigation prep and regulatory work can all be streamlined this way, with the twin aims of saving time and ensuring accuracy. For a first look at working code, open the summarization recipe in the Claude Cookbook at https://platform.claude.com/cookbook/capabilities-summarization-guide, which contains an example legal summarization implementation.

Please hold off on writing prompts until three planning questions are answered, in this order:

1. Does Claude suit the task?
2. Which details should each summary pull out?
3. How will we recognize success?

The first question often comes down to volume. Reviewing a very large set of documents by hand is slow and costly, while Claude can process and summarize vast amounts of legal text rapidly. The gain matters most where efficiency is crucial, as in due diligence, contract analysis and litigation discovery. When a colleague arrives with thousands of agreements and a limited budget, treat that as a strong sign that an LLM is the right tool.

Newcomers tend to skip the second question, assuming that "summarize this contract" is instruction enough. It is not, because any given document can be summarized correctly in more than one way. Left without clear direction, Claude can find it hard to judge which details belong in the result. Sit down with the people who will read the summaries, agree on the specific information they need, and state it to Claude for optimal results.

The third question gets settled before the build as well. Write the success criteria down alongside the list of details, so that the first batch of summaries has something to be measured against.